**Q: Our requests for quotation (RFQs) arrive as phone photos and forwarded email chains. Does the Claude for Manufacturing plugin need them cleaned up before it can tell us whether to bid?**

No. The plugin's `customer-inquiry-intake` skill reads an RFQ in whatever shape it came: a drawing package, a spreadsheet, a portal export, a phone photo of a marked-up print, or a forwarded thread. It pulls everything into one consistent form where each field says which file and page it came from. Requirements that were never stated stay separate from those stated two different ways, because the two need different things from you. The skill then checks the job against what your plant can build and names the specific constraint if one fails. It recommends bid or no-bid, but the decision stays with you.